**SharePoint search finds a file but Claude doesn't**

Sometimes a file turns up in SharePoint's own search while Claude, using the Microsoft 365 connector, misses it without reporting any error. One cause lies in the tenant's search index: if it doesn't mark a file as a document, Claude can't find that file. Claude's SharePoint and OneDrive file searches are limited to marked documents because each query carries the filter `isDocument=true`.